A real-estate portal rewrites listing blurbs in bulk, and its developer is adding an internal control panel with five buttons: Start, Stop, Remove, Open and Browse. Editors with read-only access shouldn't see buttons that would fail for them.

The panel wraps message batches (groups of Claude requests submitted together) on Claude Models on Google Cloud (Anthropic managed). Each button matches one Google Cloud IAM permission:

| Button | Permission | Route | Roles |
| --- | --- | --- | --- |
| Start | `messageBatches.create` | `POST /v1/messages/batches` | Admin, User |
| Stop | `messageBatches.cancel` | `POST /v1/messages/batches/{message_batch_id}/cancel` | Admin, User |
| Remove | `messageBatches.delete` | `DELETE /v1/messages/batches/{message_batch_id}` | Admin, User |
| Open | `messageBatches.get` | `GET /v1/messages/batches/{message_batch_id}` and its `/results` | Admin, User, Viewer |
| Browse | `messageBatches.list` | `GET /v1/messages/batches` | Admin, User, Viewer |

Admin, User and Viewer are `roles/claude.admin`, `roles/claude.user` and `roles/claude.viewer`. Viewers get Open and Browse only, and Open includes downloading a batch's results.